"Isolate services by identity" is one of Anthropic's recommendations in "Preparing your security program for AI-accelerated offense." A compromised build server should be unable to query production databases, and a compromised laptop should be unable to reach build infrastructure. Enforcement happens at the receiving end: every workload carries its own cryptographic identity, and each service accepts connections only from the specific callers named in its policy. Network segmentation can still reduce blast radius and noise, but Anthropic treats it as a backstop.